Inputs in one text file, expected replies in another: Amara, who builds quiz software for a zoo, keeps mismatching the two whenever she adds a line to her Claude tests.

The Claude Cookbook recipe "Building evals" (March 3, 2024) keeps each pair together. It defines the eval, a scored test set, as a Python list of dictionaries, each holding an input and its golden answer, the reference that the model's output is compared against:

```python
eval = [
    {"animal_statement": "The animal is a human.", "golden_answer": "2"},
    {"animal_statement": "The animal is a snake.", "golden_answer": "0"},
]
```

Here the golden answers are strings, which the recipe's exact-match grader compares with the model's text output. The recipe notes that in practice the eval might be a jsonl or csv file instead of an inline list, so Amara can store the same pairs in either format.